Preparing a container image for a lyric-translation service, a developer writes a `Gemfile` that lists only `anthropic`. The service will reach Claude through a cloud provider, and he wants to know what else belongs in the file before he ships.

In the Anthropic Ruby SDK, the Google Cloud and AWS platform clients each depend on an additional gem:

- `googleauth` is required by `Anthropic::VertexClient` (Google Cloud, Google managed) and by `Anthropic::GoogleCloudClient` (Google Cloud, Anthropic managed, in beta).
- `aws-sdk-core` is required by `Anthropic::BedrockMantleClient` (Amazon Bedrock) and by `Anthropic::AWSClient` (Claude Platform on AWS, in beta).
- `aws-sdk-bedrockruntime` is required by `Anthropic::BedrockClient` (the `bedrock-runtime` path of Amazon Bedrock).

The two Bedrock clients need different gems, so a switch between them changes the `Gemfile` too. If the translation service uses `Anthropic::BedrockClient`, he adds the gem like this:

```bash
bundle add aws-sdk-bedrockruntime
```